**Q: Citations, thinking, web search: in what order did the Anthropic TypeScript SDK add them? I thought web search came with the thinking release.**

Web search came later than thinking. In the Anthropic TypeScript SDK (`anthropic-sdk-typescript`), the order in 2025 was:

1. Citations, in version 0.36.0 (2025-01-23).
2. claude-3.7 with support for thinking, in version 0.37.0 (2025-02-24).
3. Web search capabilities for the Claude API, in version 0.41.0 (2025-05-07).

More than two months separated the thinking release from web search. A project pinned to 0.37.0 includes citations and thinking support for claude-3.7, but it predates web search, which first appeared in 0.41.0.